After reading a Python example, a C# developer building a hotel housekeeping dashboard searched the .NET package for `AnthropicBedrockMantle` and found no class with exactly that name. Each SDK names the component differently. To sign requests to Claude in Amazon Bedrock's `bedrock-mantle` endpoint with SigV4, the AWS signature scheme, use:

- C#: `AnthropicBedrockMantleClient`
- Go: `bedrock.NewMantleClient()`
- Java: `BedrockMantleBackend`
- PHP: `MantleClient`
- Ruby: `Anthropic::BedrockMantleClient`
- Rust: `bedrock_mantle::Client`

The standard client with a changed base URL is no substitute, because it supports bearer tokens only. In C#, after `dotnet add package Anthropic.Bedrock`:

```csharp
using Anthropic.Bedrock;

var client = new AnthropicBedrockMantleClient(new() { AwsRegion = "us-east-1" });
```